Before a legal document can be assembled from a firm's template, the correct automation has to be picked and its fields have to be answered. In one Claude marketplace plugin, Claude handles this stage: it finds the matching automation in the user's account, pulls the full field schema (the fields to be filled in), and limits its questions to those needed for completion. The plugin is Smarter Drafter, and its listing attributes this behavior to the Smarter Drafter MCP.